**How to add the Intuit QuickBooks plugin in Claude**

Intuit QuickBooks in Claude is a plugin that lets Claude help with three areas of QuickBooks work: sorting transactions into categories, reconciling accounts, and managing bills. Anthropic announced its availability through the Claude changelog. This guide covers checking eligibility, adding the plugin, and one point about permissions.

**Check eligibility first**

The plugin is available in the US. It works in Claude on web and on desktop, and it is offered on all plans, so your plan does not decide whether you can add it.

**Add the plugin**

1. Go to Plugins in Claude.
2. Search for QuickBooks.
3. Select Intuit QuickBooks.
4. Click Add.

Steps 2 and 3 use slightly different names. The search term is QuickBooks, while the item to select carries the fuller name Intuit QuickBooks.

**Know when Claude will ask**

Claude can make changes in QuickBooks through this plugin, and you control when it asks before making them. Some settings let Claude make changes without asking. Whether you see a request for approval before a given change depends on the settings you choose, so it is a mistake to assume that every change will be preceded by a question.